Two backend services feed a podcast archive's question box. One returns episode transcripts and the other returns show notes. After the services were merged into one Claude request, calls began returning an error, although each service works fine alone.

The difference lies in how each builds its `search_result` blocks, the citable passages of the Messages API. The transcript service sets `"citations": {"enabled": true}`, while the show notes service has citations disabled, which is the default. Citations are all-or-nothing within a request: all search results have them enabled, or all have them disabled, and a mixture is an error.

A small Python step before sending makes the blocks agree:

```python
for block in transcript_results + show_note_results:
    block["citations"] = {"enabled": True}
```

Setting `False` on every block is also valid, with one exception. When the web search tool is enabled in the same request, citations must be enabled on all `search_result` blocks.